**I gave a colleague `roles/claude.user`. That covers Claude in Model Garden too, doesn't it?**

It doesn't. `roles/claude.user` is one of three IAM roles that grant access to Claude Models on Google Cloud (Anthropic managed):

```
roles/claude.admin
roles/claude.user
roles/claude.viewer
```

The Claude models in Model Garden are the other offering, Claude Models on Google Cloud (Google managed), and access to it comes from Agent Platform IAM roles.

The mix-up is understandable, since both offerings authenticate with Google Cloud credentials, including Application Default Credentials. Shared credentials don't mean shared access, though. You grant access to each offering separately, so a colleague who needs both must hold one of the `roles/claude.*` roles above and an Agent Platform role.